**Champion Kit: "Run a play" commands**

The Champion Kit plugin for Claude Code groups three commands under "Run a play". `/champion-kit:hackathon` plans a hack day from the real backlog, or as open-ended creative play with starter ideas. `/champion-kit:office-hours` sets up office hours, puts them on the calendar if the user's connector allows it and the user approves, builds the agenda, and writes up the answers. `/champion-kit:patterns` finds repeats worth turning into rules or skills, along with good practices worth spreading.